Some of the quickest Claude API settings get too many tasks wrong: in the November 2, 2026 Claude Cookbook latency eval, 25 of 32 settings reached 95% accuracy and the other seven did not. To avoid shipping a fast but inaccurate agent, fix your minimum acceptable quality before looking at results, measure it on tasks from your own product, and repeat the measurement whenever something changes. The winner is the fastest lever combination that still passes. This practice is starting with an eval and a quality bar.